**Web search and code execution in Claude for M365 on third-party platforms**

Web search and code execution are conditional features when the Claude for M365 add-ins run through Amazon Bedrock, Google Cloud Vertex AI, Microsoft Foundry, or an LLM gateway. Whether a user has them depends on where the organization's gateway or cloud provider sends requests. That sets them apart from dictation, working across apps, and icon search in PowerPoint, which aren't available through third-party platforms at all.